Mode 1 of the amendment-history skill, in the commercial-legal plugin of Anthropic's claude-for-legal repository, summarizes all changes to a contract using a fixed template. Its opening lines are:

```markdown
# Amendment History: [Counterparty] — [Agreement type]

**Base agreement:** [date]
**Amendments:** [N] ([date of first] → [date of last])
**Last amended:** [date]
```

Three parts follow this header: "What changed — chronological," with one entry per amendment, then a "Net current state" table, and finally "Watch items."